A systems administrator at a retail chain wrote a tool that reorganizes staff groupings in Zoom. Now she must do the same for a sub account and wonders whether she loses any abilities there.

She doesn't, going by the classic OAuth scopes reference in the Zoom plugin for Claude (`anthropics/knowledge-work-plugins` repository). Scopes are the named permissions an app holds, and `group:write:admin` and `group:master` list the same 21 APIs. Eight are the read APIs of `group:read:admin`, such as listing groups and members. The rest create, update and delete groups; add, update and delete members; add and delete group admins; update group settings, locked settings and webinar registration settings; and upload and delete Virtual Background files.

The difference is the target. `group:write:admin` is "View and manage groups", while `group:master` is "View and manage sub account's groups", the one she needs.